**Q: First week with the Claude API. Why do some features make me send an extra header while ordinary messages don't need it?**

That extra value is a beta header. On Claude Platform, beta headers let you use experimental features and new model capabilities before they become part of the standard API, so a feature still in beta asks you to send its header.

On-demand compaction is one example. It lets your application choose when Claude summarizes a conversation: you send a Messages API request with the `compaction` parameter and get a summary block back in place of a reply. The feature is in beta on select models, such as Claude Opus 5.5 and Claude Sonnet 5, and its header is `compact-2026-09-04`. Send it on the summarizing request and on each later request that includes the block.